`container` goes on every request of a message thread that uses it. The reason is that a message thread, the beta feature that keeps a conversation on the Claude Messages API server for a short time, does not store the container `id`. Within the field, `skills` counts as a fixed value: it must be identical across all requests of the thread, and a change returns a 400 `thread_fingerprint_mismatch`. A different set of `skills` needs a new thread, started with the full conversation.